Approving, declining, and creating requests in a Qonto business account each have named tools that Claude can use after the account is connected. The names are `approve_request` and `decline_request`, along with `create_card_request` and `create_multi_transfer_request`. These four appear among the tools of Qonto MCP, which the Qonto plugin in the Claude marketplace provides.